**Worked example: extending a team deck with Brightdeck in Claude**

Suppose a team has a PowerPoint deck that it has used for several months, and one member needs to add a few slides before a meeting. The Brightdeck plugin from the Claude marketplace supports each stage of that job.

First come the new slides. Brightdeck can add slides to a deck that a user already has, and it can edit existing decks. According to its listing, the added slides take on the fonts, colors and layouts already in use, so the design isn't broken and the slides the team made earlier remain as they were built.

Next, the team member reviews the wording. If a slide says too much or misses a point, the content can be refined in a chat-based conversation. Speaker notes on every slide are also among Brightdeck's listed features, which matters here because the deck will be presented aloud.

The last stage is getting a file. Brightdeck offers export and download in two formats, PowerPoint (.pptx) and PDF, and its listing describes the output as "fully editable shapes and text, not flat images". Since colleagues may want to keep working on the slides in PowerPoint, the team member picks .pptx.

Four of Brightdeck's tools have names that relate to exporting and retrieving decks. The export pair is `deck_export_pptx_url` and `deck_export_pdf_url`, and the retrieval pair is `deck_get_presentation` and `deck_list_presentations`.